Sign-ups for an appliance-troubleshooting chatbot have tripled, and it keeps running out of input capacity. Every request repeats the same product manuals and instructions, and the founder is drafting a request for higher limits.

Prompt caching may remove the need. The Claude API's default input tokens per minute (ITPM) limit ignores tokens read from the cache, so caching repeated content raises real throughput under the same limit. Good candidates are system instructions and prompts, large context documents such as these manuals, tool definitions and conversation history.

With a 2,000,000 ITPM limit and an 80 percent cache hit rate, the bot could process 10,000,000 total input tokens per minute: 2M uncached plus 8M cached. Cached tokens are still billed, at the cache read rate, which is a fraction of the base input price and differs by model.